**Injecting the output of several command lines into a Claude Code skill**

A Claude Code skill may need more than a one-line command to gather context, for instance both the installed Node version and the repository's short status. The inline `` !`<command>` `` placeholder is not the form for that case. Put the lines in a fenced block instead:

````markdown
```!
node --version
git status --short
```
````

The commands run before Claude is sent the skill, and their output takes the block's place. What marks the block as executable is its opening fence, three backticks followed by an exclamation mark: ` ```! `.